# Shared Channels and Direct Messages in Claude Tag Compared

Claude Tag uses two access arrangements, depending on where a conversation takes place. Shared channels, where Claude works alongside many people at once, run under agent identity: Claude has its own tool accounts, which an admin sets up and ties to the workspace. Direct messages (DMs) run as the user.

| | Shared channel | Direct message |
|---|---|---|
| Account used | Claude's own, tied to the workspace | The user's individual claude.ai account |
| Connectors and credentials | Defined by an admin | The user's own |
| Acting party | Claude as itself | The user, whose name is on the result |

**What permission depends on.** In channels, agent identity shifts permissions from per-user to per-channel. The question "what can this user do?" gives way to "what can this agent do in this compartment?" This departs from per-user Access Control Lists. Someone in a channel who has no direct access to a repo can still ask Claude to read it, provided the channel's profile grants Claude that permission. Anthropic describes the arrangement as unusual, but thinks it a necessary step toward an access model that works for autonomous, multiplayer agents.

**What suits a DM.** Because a DM carries the user's own connectors and credentials, Anthropic calls it the right place for tasks and tools that should never live in a channel. Its examples are email drafts and software that only that user has a license for.

**How access under an agent identity ends.** Revoking an identity ends Claude's access everywhere that identity was used. According to Anthropic, this takes much less effort to manage than auditing individual agent actions across dozens of user accounts.